**I've got a plugin marketplace for Claude Code sitting in a folder on my machine. What does "hosting" it actually involve, and when am I ready?**

Hosting means pushing the marketplace directory to a git host. That directory is the one containing `.claude-plugin/marketplace.json`, along with any plugins stored inside it. The repository can be private, and anyone with access can register it in Claude Code and install your plugins.

You're ready once you can install a plugin from the marketplace on your own machine. A passing `claude plugin validate` alone isn't enough, since some problems surface only when the marketplace is added or a plugin is installed. Before you push, set a top-level `name` that other authors are unlikely to pick, because a user can't have two marketplaces with the same name.